**What does the executor pass to the advisor?**

*New to this. I assumed my model writes a question or summary as an argument when it calls the advisor tool. How do I shape that argument?*

There is no argument to shape. The advisor tool (beta, Claude Messages API) accepts no parameters at call time. When the executor, meaning the model doing the task, invokes it, the history is forwarded automatically to the advisor model: the task, each tool call and each result. Anthropic's alternative prompt for Claude Haiku 4.5 tells the executor, "The advisor sees exactly what you've done."

Your configuration goes on the tool definition, shown here in Python:

```python
tools = [
    {
        "type": "advisor_20260301",
        "name": "advisor",
        "model": "claude-opus-5-6",
    }
]
```